**Q: I've run big migrations before, so I'm curious about the mechanics. How did Optiver get roughly 10 million line changes done going from C to C++?**

Optiver's engineers used Claude Code to build a tool that rewrote the code automatically, and that tool made nearly all of the roughly 10 million line changes in the firm's large options trading system. When tests caught a problem, coding agents fixed it. Agents also did most of the code review, with engineers checking their work.

One engineer oversaw the entire project, which took several months, according to Anthropic's case study on the firm. Optiver estimates that the same job would have taken several years just two years earlier.